**Q: I'm new to this and want to clear out old logins on Claude, but I'm nervous about kicking myself out. How do I tell which entry is the one I'm on?**

Look for the badge. In Claude's Active sessions list, the "Current session" badge marks the session you're using right now. The entries without it are your account's other active sessions.

You'll find the list by clicking your profile icon in the bottom-left corner and going to Settings > Account, where the section is named Active sessions, or "Where you're logged in" in the updated Settings layout. To stay signed in on the device in front of you, leave the entry marked Current alone, because choosing "Log out" on it logs out the device you're using.